**Q: If I connect Claude to Databricks, does it get to see every table in the workspace?**

Not when you sign in to the Databricks connector with your own Databricks account. In that case Claude can only access the data and execute the functions that your account has permission to use in Unity Catalog, the Databricks layer through which the integration reaches your organization's data.

The limit covers both data and functions. A table that your account can't use is also unavailable to Claude, and so is a Unity Catalog function (a custom Python or SQL function your organization created) that your account isn't permitted to run. Two colleagues who each sign in with their own accounts give Claude access that follows their own permissions.